**Sizing `max_tokens` when thinking is on**

Because `max_tokens` in the Claude API covers thinking and response text combined, its value has to be large enough for both. A limit sized only for the visible answer can be used up partly by thinking. When output reaches the cap, the response stops and reports:

```text
stop_reason: "max_tokens"
```

Seeing that value means the request ran into its output ceiling, and a higher setting leaves more room for reasoning plus the reply.